`err.status` and `err.headers` are properties of a caught `Anthropic.APIError` in the Anthropic TypeScript SDK. They hold the status and the headers of the response that the Claude API returned. If no response arrived, each of them is `undefined`, and for that reason header lookups use optional chaining:

```typescript
try {
  await client.messages.create(params);
} catch (err) {
  if (err instanceof Anthropic.APIError) {
    console.log(err.status);
    console.log(err.headers?.get("retry-after"));
  }
}
```